An eval subset, meaning a portion of your evals or test cases, is the place to validate a revised code-review prompt for Claude Opus 4.8. Iterate on the prompt against that subset and check whether recall or F1 score improves. Recall is the share of real bugs that get reported, and F1 score combines recall with precision.